**New to this. If Claude's Code Review only reads my repository, what will I see it do on the pull request itself?**

Code Review, available on Team and Enterprise plans for GitHub repositories, can take four kinds of action on the pull request. It posts comments, including findings placed inline on the affected lines. It posts a check run named **Claude Code Review**, whose details list the findings. It resolves comment threads that it opened earlier itself. And when someone with write access leaves a comment command such as `@claude review`, it can react to that comment with 👀. None of this includes pushing commits, because repository access inside a review is read-only.